**Artifacts and Tools: Two Kinds of Governance in the JFrog Plugin for Claude Code**

JFrog's plugin for Claude Code governs both the artifacts an agent consumes and the MCP tools an agent uses, and a different JFrog component handles each.

| | Artifacts | MCP tools |
|---|---|---|
| JFrog component | Artifactory | JFrog AI Catalog |
| What happens there | Artifacts are scanned, verified and governed | Centralized allow and block policies are enforced across all agent activity, according to the plugin's listing |
| Related capability | Vulnerability scanning, provenance verification and curation checks | Governance of MCP tools and AI assets |
| Sample prompt | "Is it safe to upgrade to package-name version X.Y.Z?" | "Which MCP am I allowed to install?" |

On the artifact side, agents draw artifacts through Artifactory, and the rules applied to them are the organization's own security and compliance policies. A second sample prompt in the listing concerns curation: "Show me curation audit events from the last 7 days".

On the tool side, the JFrog AI Catalog's policies determine which MCP tools are allowed and which are blocked. JFrog's listing says the result is a single point of control covering the artifacts flowing through an organization's pipelines as well as the tools its agent may use.

Two further key capabilities complete the list. One is visibility into build and artifact metadata, which fits the sample prompt "Which build produced artifact-name in repo-name?" The other is project administration, including repository creation and permission management, which fits "Provision a new project and create a local NPM repository for it."